**Should I wrap every Claude call in a span by hand?**

*Last time I instrumented an API client, I wrote the spans myself around each call. I assume the Anthropic TypeScript SDK needs the same treatment.*

You don't need manual wrappers to get a span per request. The Anthropic TypeScript SDK (`@anthropic-ai/sdk`) emits an OpenTelemetry span, a trace record of one operation, for each request that it sends.

There is one condition: your application must register an OpenTelemetry tracer provider. The SDK produces its spans when that provider is registered, so registration is the first thing to check if none show up. Delivering the spans to your observability platform is a further setup step, covered in Anthropic's guide "Set up OpenTelemetry with the Anthropic SDK".